**Does changing Claude's Slack configuration emit any kind of event?**

Yes. The Activity Feed has Claude Tag events, and a Claude Tag change records them. Claude Tag is Claude working as a teammate in Slack, and Claude Enterprise organizations can change its channel and workspace settings through the Claude Tag API, which is in beta under the `experimental-claude-tag-2026-10-21` header.

Those events answer a different question than an audit does. Auditing through the Claude Tag API tells you which settings apply and where each one comes from. The Activity Feed events are what a change records when it is made. Keep both in mind when a value surprises you, since the API, claude.ai and Slack can all change the same setting and the later change wins.